**How mature is upload checking in Inference hooks, and is metadata all my server gets?**

File checks are in beta, and they cover only some uploads on claude.ai. For a covered file, in a Claude Enterprise organization with **Check files** on, the `file` event fires before the file is stored. Like the rest of Inference hooks, the check runs on Anthropic's servers, which call your AI security server (your HTTPS verdict service) for an allow or deny.

The file frame, the payload describing the upload, holds the file's metadata and its sensitivity labels. The whole file is included only if an Owner has turned on **Send file content**; without that setting, your server decides from the metadata and labels.